People who don't yet have an account with a developer's product can create one during the act of connecting to its MCP connector from Anthropic's directory. The developer enables this by adding Claude as a sign-in option. The condition is that the connector is Verified, a label that Anthropic decides and that has no separate application. The directory calls this benefit sign-up from Claude.